**Programmatic tool calling: which chains it suits**

Programmatic tool calling is a Claude API feature that runs a chain of tool calls from code. The intermediate results stay in that code, and only the filtered result enters Claude's context. It fits chains whose intermediates don't matter, where the final output is all the model needs to see. On agentic search benchmarks, the feature's documentation reports 24% fewer input tokens together with a higher score. That figure is directional, and a project's own eval shows what it saves there.